Special-case code for spotting a server tool that hasn't run yet is unnecessary in a consistent Claude Messages API agent loop. Three habits cover it: return Claude's content unmodified, put nothing but `tool_result` blocks in the user reply, and leave `tools` as it was. For the history, don't merge the two responses; store the initial response, then your results message, then the next response, each separately. Apply this to every response with `stop_reason: "tool_use"` when the Resumable Messages beta isn't enabled.